Sellers on secondhand marketplaces can type anything into a listing. That worries a developer whose vintage-camera scout reads listings and sends offers for collectors, after she spots a description worded like a set of commands.

Her concern matches a standing caution about Claude's browser use tool (`browser_toolset_20260801`). With this tool Claude reads live webpages and acts on them, which has two consequences. Everything a page supplies is untrusted input, so listing text, titles, and labels get no more trust than any other outside content. The actions Claude takes can also have real effects: an offer submitted through her application's browser is an actual offer.

She should build the scout around both points, and review the browser use tool's security considerations before she deploys it to collectors.